The project-boards skill in Task Manager for GoHighLevel, a Claude marketplace plugin, works with GoHighLevel Project Management. It shows spaces, lists and columns, adds project tasks, moves them to another column or list, assigns them and comments on them, after approval. The plugin covers project boards only when Project Management is turned on in the user's GoHighLevel location.